**I'm auditing IAM for our self-hosted Agent Proxy's Google Cloud service account. Which roles are off limits? And we use Workload Identity Federation, so should I strip Token Creator everywhere?**

Off limits are Owner, Editor, and any role that grants roles or creates service account keys. Also don't give the proxy's identity Service Account User or Service Account Token Creator on itself, on the orchestrator's service account, or on their project, folder, or organization.

Don't strip Token Creator everywhere, though. If the proxy's credential file (the one `GOOGLE_APPLICATION_CREDENTIALS` points to) uses federation or impersonation that needs a Token Creator grant, leave that grant in place. It belongs to the federated principal or source credentials, and sessions must not be able to use those.